Custom launcher code for a self-hosted Claude Managed Agents worker (beta) can make work items fail for sessions that have memory stores attached. As long as memory support is on, the worker refuses to proceed memory-less when one particular value is absent from the work item, and it fails the item instead. The value your code must pass along is the work item's `secret`, which C# and Go name `Secret`.